**Briefing: The Figures Block Reported for codename goose**

Block, the company behind Square, Cash App and Afterpay, runs its open source AI agent, codename goose, internally with Claude on Databricks. The figures below are Block's own, as published in Anthropic's case study, and describe the deployment at that time.

**Reach.** About 4,000 of Block's 10,000 employees were active goose users. They came from 15 different job profiles, among them sales, design, product, customer success and operations.

**Growth.** Adoption doubled within a single month. User engagement rose 40-50% weekly as employees found new use cases.

**Time saved.** Three quarters of Block's engineers (75%) saved 8 to 10+ hours every week with goose. Block credited this with accelerating velocity and cutting down on busywork.

**Model quality.** Claude 3.5 Sonnet became the only model to consistently achieve 100% success on Block's benchmark tests. After benchmarking, Block found that Claude had consistently outperformed other models in goose to date. Bradley Axen, Principal Data and Machine Learning Engineer, limited the claim to Block's own priorities: "For the tasks we care about measuring specifically, the Claude family has performed the best."

**Target.** Block aimed to save 30% of employee time through AI in 2025. That figure was a goal rather than a measured result. Axen argued that time savings are not the upper limit: "The ceiling isn't saving 100% of your time. It's actually higher because you can have a whole team of agents working on your behalf, doing more than you could alone." The company's broader aim was to stop being constrained by delivery speed and be limited only by how fast it can innovate.